`bot_notification` is a webhook event of the Zoom Chatbot API. According to the Team Chat skill in the partner-built Zoom plugin for Claude, it has two triggers: a user sending a message to the bot, and a user running a slash command. The skill gives its use cases as processing commands and integrating a large language model (LLM).